To learn which settings source is keeping a Claude Code plugin active after the user disabled it in `~/.claude/settings.json`, run either `/plugin` or `claude plugin list`. Both identify the source that re-enabled the plugin, which might be the organization's managed settings force-enabling it through `enabledPlugins`. Next to that source, each command displays the text `Disabled in ~/.claude/settings.json but still loads`.